# MCP skills when Claude Code runs on a cloud provider

An MCP skill is a skill that Claude Code loads from a Model Context Protocol server. When Claude Code runs through a cloud provider, these skills are off until an administrator enables them. Five providers support them: Amazon Bedrock, Claude Platform on AWS, Google Cloud's Agent Platform, Claude Models on Google Cloud (Anthropic managed), and Microsoft Foundry. Each developer needs Claude Code v2.1.347 or later, a supported session type, and a supported model, meaning a Fable model, or Claude Opus 4.8, Sonnet 5, Haiku 5.5, or later.

The switch is the managed setting `disableDirectMcpSkills`. An administrator sets it to `false` in the highest-ranked admin source that reaches cloud provider sessions. Where that source already holds `false` for Team or Enterprise members, cloud provider sessions get MCP skills too.

Three matters deserve attention before the value changes.

The first is trust. Anthropic doesn't scan these skills, so enabling them is appropriate only when the administrator trusts the servers that developers add.

The second is the network path. Claude Code has to connect to the cloud provider's endpoint. A connection through a Claude apps gateway leaves MCP skills off. The same holds when `ANTHROPIC_BEDROCK_BASE_URL` or a comparable variable directs traffic to a proxy or an LLM gateway.

The third is compliance. On a cloud provider, Claude Code doesn't check the compliance settings of the Anthropic organization. Any HIPAA or zero data retention requirements therefore have to be weighed by the administrator, who decides whether they permit MCP skills.